**Q: I learn best by copying something and then tweaking it. Could someone paste a full curl command that creates an agent on the Claude API, with model settings, a prompt and tools?**

Here is a complete call to Create Agent, an endpoint of the Claude API's Managed Agents beta. The `managed-agents-2026-04-01` beta header is required. The body sets the model, labels, metadata, multiagent workflows, system prompt and agent toolset.

```bash
curl https://api.anthropic.com/v1/agents \
    -H 'Content-Type: application/json' \
    -H 'anthropic-version: 2026-10-21' \
    -H 'anthropic-beta: managed-agents-2026-04-01' \
    -H "Authorization: Bearer $ANTHROPIC_API_KEY" \
    -d '{
          "model": {"id": "claude-opus-5-5", "effort": "high", "speed": "standard"},
          "name": "My First Agent",
          "description": "A general-purpose starter agent.",
          "metadata": {"foo": "bar"},
          "multiagent": {"type": "multiagent_20261001", "workflows": {"type": "enabled"}},
          "system": "You are a general-purpose agent that can research, write code, run commands, and use connected tools to complete the user'\''s task end to end.",
          "tools": [{"type": "agent_toolset_20260401"}]
        }'
```

The `'\''` sequence is how the shell writes an apostrophe inside the single-quoted body.